**I'm new to all this and a little uneasy about handing my teaching work to AI. What is my role supposed to be if the AI is producing the material?**

You stay in the driver's seat. Claude Academy's AI Fluency for K-12 Educators course describes four things the educator does in its 4D workflow, which is named for Delegation, Description, Discernment, and Diligence. You decide what AI touches in the first place. You shape how it responds. You evaluate what comes back. Finally, you take full ownership of the final output. The video in the lesson "Tying it all together" shows an educator working this way on a real teaching task.